A user types "Which diet emphasizes olive oil?" into a semantic search box backed by Voyage AI embeddings (numerical representations of text for measuring similarity of meaning). To represent that text as a question seeking supporting material, Voyage AI can embed it with a fixed instruction in front: `"Represent the query for retrieving supporting documents: "`. The application triggers the addition by passing `input_type="query"` on the embedding request, and the prefix is prepended before the text is converted to a vector.